Meetings, Projects, Connectors, Enterprise admin, Artifacts, Claude Code, and API and developer are the categories in which Anthropic lists Claude features that have not yet become generally available. All of the listed features are marked Beta, the label for features stable enough for regular use but still being refined. These categories and statuses appear in the Claude Help Center's table of current beta and research preview features.